A developer building a legal-brief drafting tool has collected a separate recovery routine for each way that a long Claude response can stop, each one copied from the instructions for a different feature. She wants to know what happens to those routines if she adopts one mechanism for picking a stopped turn back up.

That mechanism is Resumable Messages, a beta feature of the Claude Messages API. It is enabled with the beta header `resumption-2026-10-08`. A stopped response can return a resumption token, which a later request sends to continue the turn.

Once a request enables Resumable Messages, its rules take precedence: they replace the steps that other features' documentation gives for the same stop. For her requests that enable the feature, she follows the Resumable Messages rules for such a stop and sets aside the older per-feature steps.